The `setting` field of an `endpoint_changes` entry names a changed endpoint setting of a Claude Desktop deployment configuration by its path. It appears in the `claude_desktop_deployment_configuration_updated` activity of Anthropic's Compliance API (`GET /v1/compliance/activities`). The paths are:

```
inference.baseUrl
inference.credential.ssoStartUrl
inference.credential.oidc.issuer   (or .authorizationUrl, .tokenUrl, .resource)
otlp.endpoint
banner.linkUrl
mcp.managedServers["<server name>"].url
group_settings["<group id>"].banner.linkUrl
```

In the last two, a list element is named in brackets by its JSON-quoted name.